# Troubleshooting tools defined in a message (Claude API, beta `inline-tools-2026-09-15`)

This beta lets a request define a tool *by value*: a `role: "system"` message carries a `tool_addition` block with the tool's full definition. The entries below cover its limits.

**A 400 when every tool is deferred.** A deferred tool is one marked `defer_loading: true`. If all entries in `tools` are deferred, the API rejects the request unless two conditions both hold: the request sends the `inline-tools-2026-09-15` header, and `messages` contains a `tool_addition` block. The simpler remedy is to leave one tool non-deferred. A tool search tool qualifies.

**One full cache miss after the first inline definition.** Look at `tools` again. When all of its tools are deferred and the request is accepted through the exception above, the first tool defined by value costs one full cache miss. A non-deferred entry in `tools` keeps the conversation out of that case.

**A 400 after redefining a tool.** Compare the type of the old tool with that of the new one. A name can be reused with a changed description or schema, but giving it to a different type of tool is a 400. Choose a fresh name for the new tool.

**Computer use or browser use cannot be defined inline.** During the beta, these two tools cannot be defined in a message. Declare them in `tools` and add them by reference, meaning that the message points to the declared tool.

**Doubt about where `cache_control` belongs.** A tool defined by value offers two positions, on the `tool_addition` block or inside the definition. Use one of them and never both. A definition with `defer_loading: true` takes no `cache_control` at all.